**`theme.inputs.light` and `theme.inputs.dark` in a Claude Code mod**

In a Claude Code mod that sets colors for the Claude Desktop app's Code tab, `theme` is the value that `makeColors` returns, and its `inputs.light` and `inputs.dark` objects accept message colors for each mode. This JavaScript goes in `register.js`, between the `makeColors` call and the `register` function:

```javascript
Object.assign(theme.inputs.light, { 'bg-user-message': '#d9c4a0', 'text-user-message': '#2a241d' })
Object.assign(theme.inputs.dark, { 'bg-user-message': '#4a3a2b', 'text-user-message': '#f0e7d7' })
```

The user's bubble turns tan in light mode and brown in dark mode. To check it, place the mod under `~/.claude/skills/`, move other theme mods out of that directory, start a new local session, and send a message.